Session and Threads are the Inspector tabs that report cost in the Claude Console session viewer for Claude Managed Agents (beta), which Developers and Admins can open. Session shows details and metadata, cumulative cost over time, and spend against the session's budget when one is set. Threads lists every thread with status, context size, and cost; selecting a thread reveals more, such as its agent, model, and context usage.